A screenshot posted in a public forum by a developer at a board-game publisher shows the secret for the company's private link between Claude and its rules database. He wants that secret to stop working.

The link is an MCP tunnel on Claude Platform (research preview), and the secret is its tunnel token. Archiving the tunnel invalidates the tunnel token and detaches the tunnel's domain. The developer archives it from the **MCP tunnels** list in the Claude Console. The breach-response procedure also permits archiving over the API.

Order matters here. Archiving is the third breach-response step, after stopping the tunnel stack and detaching the upstream MCP servers. The same action appears in routine teardown, where it falls between stopping the stack and removing stored credentials. Claude Enterprise has separate steps for both tasks.